A systems administrator supports a build engineer whose home directory is shared by several servers. Claude Code reports "Two Claude Code config files exist," meaning it uses `~/.claude/.config.json` and ignores `~/.claude.json`. They have identified the unwanted file and updated every host to the version the message names or later. The engineer suggests deleting that file now, while her sessions are still running.

The remaining steps in Claude Code's fix go in this order:

1. Stop her Claude Code processes on every host.
2. Move the unwanted file out of its folder. Moving rather than deleting lets her put it back.
3. Hold off on starting Claude Code on any host until no host still lists the moved file at its old path.

Once one of the two files is gone, Claude Code stops showing the message.